The Attentive MCP server offers email design features to marketers who connect their Attentive account to Claude or another AI assistant. With them, a user can create and edit email templates, apply brand kit styles and fonts, and use existing brand assets. As with the server's other features, the Claude marketplace listing says that availability depends on the account and its enabled capabilities.